**Create External Storage: error codes with status 403, 409 and 503**

Create External Storage (`POST /v1/organizations/external_storage`) is a Claude API beta endpoint, enabled with `anthropic-beta: efs-2026-10-01`, for registering a bucket in the organization's own cloud account. Apart from its HTTP 400 codes, it has three more, each reported in `error.details.error_code`:

| Code | HTTP status |
|---|---|
| `sandbox_egress_restricted` | 403 |
| `storage_already_registered` | 409 |
| `authorization_check_unavailable` | 503 |

The 409 code means the organization already has External Storage for that bucket that it has not deleted.